**Only 20 service accounts come back for my workspace. What's the max page size on that Claude API call?**

The maximum is 100. On the beta List Service Account Workspace Members endpoint, the optional `limit` query parameter sets the number of results per page. It defaults to 20, which is what you are seeing, and its minimum is 1.

```
GET /v1/organizations/workspaces/{workspace_id}/service_accounts?limit=100
```

If there are more members than one page holds, pass the response's `next_page` cursor as the `page` parameter of the next request. Authenticate with an OAuth access token that has the `org:admin` scope, because Admin API keys are not accepted.